**Correct answers that an eval marks wrong for their route**

Many tasks have more than one valid solution. If an eval for a Claude agent insists on one order of tool calls, one wording or one intermediate step, a run that reached the right result by other legitimate means is scored as a failure. Scoring should instead ask two things: is the answer right, and is it appropriately grounded? Leaving the route open in this way is called grading outcomes rather than paths.